Over 400 intellectual property (IP) teams across 6 continents use one company's AI patent software, by that company's own count. The work they use it for covers drafting patent applications, prosecution, claim charts and invention harvesting. The company is Solve Intelligence, and the figures appear in its entry under Communications in "Powered by Claude", the directory where Anthropic lists businesses that use Claude.